**Q: I registered my own GitHub App for the Claude Code GitHub Action (we go through a cloud provider) and downloaded a `.pem` file. How do I get the workflow to act as that app?**

Store two repository secrets. `APP_ID` is the GitHub App's ID, and `APP_PRIVATE_KEY` is the contents of the `.pem` private key file. A step using `actions/create-github-app-token@v2` turns them into a token. Give that step `id: app-token` so that the `anthropics/claude-code-action@v1` step can read the token as its `github_token` input. The example uses Amazon Bedrock, and the cloud sign-in step, which belongs between these two steps, is omitted:

```yaml
- name: Generate GitHub App token
  id: app-token
  uses: actions/create-github-app-token@v2
  with:
    app-id: ${{ secrets.APP_ID }}
    private-key: ${{ secrets.APP_PRIVATE_KEY }}

- uses: anthropics/claude-code-action@v1
  with:
    github_token: ${{ steps.app-token.outputs.token }}
    use_bedrock: "true"
```

These two secrets are needed only for a custom GitHub App.